**Is cron scheduling for agents beta only on the newer models, or can I pick an older one and skip the header?**

Changing models won't avoid it. Scheduled deployments, the Claude Managed Agents feature that lets an agent start sessions on a recurring cron schedule, are in beta on every model. The required beta header is:

```
managed-agents-2026-04-01
```

Beta headers give access to experimental features and new model capabilities before they become part of the standard API. The feature is available, with beta status, on three platforms: the Claude API, Claude Platform on AWS, and Claude Models on Google Cloud (Anthropic managed). You create and manage deployments with the Deployments API, part of the Claude API.